Take a route named `docs`, a Model Context Protocol (MCP) server that listens on the path `/mcp`, and a Claude Enterprise MCP tunnel whose tunnel domain is `abc123.tunnel.anthropic.com`. A route is the tunnel stack's named pointer to one server. Its name becomes a subdomain, giving the hostname `docs.abc123.tunnel.anthropic.com`. Appending the server's path produces `https://docs.abc123.tunnel.anthropic.com/mcp`, which is the connector URL for that server in claude.ai.